The Feature Development Plugin is one of Anthropic's own plugins, kept at `plugins/feature-dev` in the `claude-plugins-official` GitHub repository, which also hosts the plugin marketplace of the same name for Claude Code. It supplies a structured workflow of 7 phases for building new features. Specialized agents handle three parts of that work: exploring the codebase, designing the architecture, and reviewing the quality of the result.